The Code Modernization plugin requires Claude Code, and it is installed from Anthropic's marketplace with one command:

```
/plugin install code-modernization@claude-plugins-official
```

Its README warns that some steps start many agents at once, so a large system should be expected to consume real usage. The advice that follows is to begin with one module or one unit as a pilot and not to run the plugin on the whole estate first.